The `verify` skill in the anthropics/healthcare GitHub repository lives at `plugins/healthcare/skills/contracts/.claude/skills/verify/SKILL.md`. It tells Claude how to drive the runtime surface of the contracts engine, which is an MCP (Model Context Protocol) server spoken to over stdio, so that changes can be verified end-to-end. Its scope is limited to two places in the healthcare plugin: the `skills/contracts/` directory and the `servers/documents/` directory that holds the server.